Three kinds of requirement can be placed on workspaces that a Claude Platform organization creates from now on. You can fix Anthropic Human Review as on or as off, you can insist on customer-owned storage or a customer-managed encryption key, or you can point to one exact bucket or key. The review choice sits under **Who reviews flagged cases?** in the Claude Console. All three belong to the optional Enterprise Frontier Safeguards (EFS, in beta) setting called **Policy for new workspaces**.